**Q: What options does custom-connector try, and in what order?**

The `custom-connector` skill in the Claude for Manufacturing plugin works down a seven-tier access ladder, which is an ordered list of ways to reach a plant system:

1. Vendor MCP
2. Community MCP
3. A scoped API wrapper
4. A read-only database view
5. A Zapier bridge
6. Screen automation, as a last resort
7. A scheduled export contract

The skill takes the rungs in this order and stops at the highest one that actually works. If a vendor MCP server does the job, nothing further down the ladder gets built.